**Claude API authentication inputs of the Claude Security GitHub Action**

`anthropic_api_key` is the Claude Security GitHub Action's input for a Claude API key. The action takes no Claude subscription token. Workload identity federation is the alternative, configured by four inputs: `anthropic_organization_id`, `anthropic_federation_rule_id`, `anthropic_service_account_id` and `anthropic_workspace_id`. None of these inputs has a default. When `model_base_url` is not set, a base URL in the job's environment or in a Claude Code settings file can fail the job.

```yaml
        with:
          anthropic_api_key: ${{ secrets.ANTHROPIC_API_KEY }}
```